A team may prefer that a retry on a second model be charged at standard rates. Under server-side fallback, the Claude API beta that reruns refused requests on another model, any attempt made in fast mode is charged according to fast mode pricing. To get standard speed and standard prices for a particular fallback attempt, the team edits that model's entry in the `fallbacks` field and sets `speed` to `null`.